**Q: Streaming from Claude Fable 5 with a fallback set to Opus 4.8. If the safety classifier rejects the prompt right away, what event do I get?**

No fallback event at all. When the classifier blocks before any output has reached your client, server-side fallback retries invisibly, and the stream simply opens with the Opus 4.8 response. No fallback SSE (server-sent) event is emitted, so there is nothing for your event loop to handle at that point. To learn afterwards that it happened, check the final message: a `"fallback_message"` entry in `usage.iterations` shows that the fallback model served the turn. This applies to requests sent with `fallbacks` and the beta header `server-side-fallback-2026-06-01` on the Claude API or Claude Platform on AWS.